After an Owner on the Enterprise plan creates a role for administering Claude in Slack, the role still has to be assigned. If the intended member is already in a suitable group, open the role from the **Roles** page and add the group on the **Details** tab. Otherwise, use **Add group** at **Organization settings > Groups**, choosing the role under **Roles** and the person under **Members**. Both routes exist because a custom role, including one carrying **Claude Tag Admin**, applies through the groups it's assigned to.